A warehouse analyst wants Claude, working in her team's Slack channel, to both read from and write to an inventory service that demands a login on every request.

Create Bundle Credential, a Claude Tag endpoint in the beta Organization API, sets this up. It adds a credential to a Bundle, the package attached to Slack channels or workspaces:

```
POST /v1/organizations/claude_tag/bundles/{bundle_id}/credentials
```

Sessions that use the Bundle can then reach the credential's hosts and paths with any HTTP method, which covers her reads and her writes. Claude Tag adds the credential to those requests.

There is a limit in an Anthropic-hosted environment: there, this does not apply to Claude's fetch tool or to API requests and Git operations on GitHub. If her sessions run in such an environment, the credential does not extend to those requests.